A case-review tool at a consulting firm lets a reviewer pick three employees and see their Claude conversations. Its developer looks for one consistent way to narrow results by person and finds that it exists for only some of them.

In the Compliance API for Claude Enterprise organizations, listing sessions across the whole organization has no prerequisite step beyond a Compliance Access Key with the `read:compliance_user_data` scope. Narrowing by person depends on the endpoint family.

The remote session list, at `/v1/compliance/apps/sessions/remote`, covers sessions in the cloud and can be filtered to specific users. It needs user IDs, so the tool first fetches them from the List organization users endpoint.

The local session list, at `/v1/compliance/apps/sessions/local`, covers sessions on users' machines and offers no user filter. The tool cannot ask that list for three particular people.